# `sshClientPath` (beta) on Windows in Claude Desktop v3.6556.1

`sshClientPath`, a beta managed configuration key, began accepting more SSH clients on Windows in Claude Desktop v3.6556.1 (2026-10-22). It could point to Git for Windows' `ssh.exe` or to another OpenSSH 8.5 or newer under Program Files. This applies where device management, or the bootstrap server that device management names, sets the key and also sets `sshTransport` to `system-openssh`.